**Every paginated API I've used takes `page=2`, `page=3` and so on. Same deal for Claude Code usage reports?**

Not in the Claude Code Analytics API. Its `page` parameter is a string, not a page number. The value is a cursor token, and you copy it from the `next_page` field of the response you just received. The token is opaque, so pass it back exactly as given rather than building or editing it. The parameter is optional, and your first request goes without it. A follow-up request to this Admin API endpoint looks like this:

```bash
curl "https://api.anthropic.com/v1/organizations/usage_report/claude_code?\
starting_at=2025-09-08&\
page=page_MjAyNS0wNS0xNFQwMDowMDowMFo=" \
  -H "anthropic-version: 2026-10-21" \
  -H "x-api-key: $ANTHROPIC_ADMIN_KEY"
```